A technical writer has watched one account in anthropics/claude-code-playground, the Anthropic DevRel team's GitHub repository of Claude Code setups, skills and demos, repeatedly disparage a whole group of people. She wants to know whether such a pattern can end in removal for good. It can. The repository's Code of Conduct sets out four levels of Community Impact Guidelines, and level 4 is Permanent Ban. It applies to someone demonstrating a pattern of violation of community standards, including sustained inappropriate behavior, harassment of an individual, or aggression toward or disparagement of classes of individuals. The consequence is "A permanent ban from any sort of public interaction within the community." Unlike level 3, Temporary Ban, it has no specified period. Community leaders determine the consequence by following these guidelines.